A paid Claude plan and a data connector, such as a warehouse or CRM, are what a person needs to use Anthropic's renamed dashboards product. Any paid plan qualifies, and the product can be reached from web, desktop, or mobile. Anthropic set out these conditions in the Claude changelog entry announcing the general availability of Claude Data, previously Claude Dashboards.